**Can I ask the Security posture endpoint what a control looked like last week?**

*I'd like to backfill my SIEM from it.*

No. The Security posture endpoint of the Compliance API returns current results and keeps no history. The record over time comes from the attestation activities in the Activity Feed, which your security information and event management (SIEM) store collects, but the feed can deliver an activity late. As a result, the endpoint can show a change that your stored activities lack, and the reverse can happen too. Comparing the two once a day tells you what the SIEM store is missing. An integration that only reports current results can skip that comparison.